A team's metric definitions need explaining only once, in chat, for every later quarterly business review deck to use them without a rebriefing. Likewise, a conference agenda brainstormed in chat means the budget and logistics doc is built knowing the headcount, the city, and the speakers. Anthropic gave these scenarios in its August 25, 2026 announcement as examples of one memory serving both Claude chat and Claude Cowork, with Cowork producing the decks and the doc.